**How big a debate should the final launch decision for an enterprise agent be, and who has to approve it?**

It should be a small one. Anthropic's forward deployed engineering (FDE) playbook says the go-live decision, step 11 in Phase 4, "should be close to mechanical." Stakeholder teams already agreed to the acceptance criteria during discovery and design in Phase 2, and the evidence against those criteria was gathered while building and testing the agent in Phase 3.

What remains is for the team to record the go/no-go decision together with that evidence. It then finalizes sign-off from the business sponsor and from any required governance stakeholders.